A machine learning engineer depends on a classification library written in a different language from the rest of his company's software. He wonders whether an AI coding tool has ever ported something like it, low-level code included, with results that checked out. Anthropic's customer story about Wiz reports such a case. After first migrating the Python PDF library pypdf, Wiz engineer Liron Levin completed a second migration with Claude Code: he converted fastText, a 20,000-line C++ data classification library, to Go, the language of Wiz's entire codebase. The conversion took two days, and Claude Code wrote Go assembly code as part of the process. The result was 5,434 lines of verified Go code, which passed 100% of model validation tests.